A written answer about a security control in claude.ai might remain in Anthropic's storage even after someone tried to clear the attestation that it belonged to, or to replace that attestation with a new one. The condition for this is an error during the clear or replace action. The leftover data in that case is the Security posture attestation's comment.